**So I finally got a PDF working with citations, and now I'm staring at the response wondering what to parse. Could somebody walk me through one citation?**

A PDF citation from the Claude API has the type `page_location`:

```json
{
  "type": "page_location",
  "cited_text": "The exact text being cited",
  "document_index": 0,
  "document_title": "Document Title",
  "start_page_number": 1,
  "end_page_number": 2
}
```

`cited_text` holds the supporting passage, and it isn't counted toward output tokens. `document_index` tells you which document in the request it came from, counting from 0, and `document_title` gives that document's title. `start_page_number` is 1-indexed, so 1 means the first page. `end_page_number` is exclusive, so the last page covered is one less than the value shown. This example covers page 1 alone.